**Calling `GET /v1/organizations/tunnels` with curl**

`GET /v1/organizations/tunnels` is the deprecated Anthropic Admin API endpoint that lists an organization's MCP tunnels, and a curl call to it looks like this:

```bash
curl https://api.anthropic.com/v1/organizations/tunnels \
    -H 'anthropic-version: 2026-10-21' \
    -H 'anthropic-beta: mcp-tunnels-2026-05-19' \
    -H "Authorization: Bearer $ANTHROPIC_API_KEY"
```

The three headers set the API version, name the beta and pass the credential from `$ANTHROPIC_API_KEY` as a bearer token. The call works during a migration window, after which the endpoint will be removed. New integrations should use `/v1/tunnels` on the Claude API instead.